Authorization in SEP-3415, the Model Context Protocol (MCP) Events extension created 2026-10-05, works at three moments. At subscribe time the server checks the caller's permission and refuses with `Forbidden`. At delivery time it periodically re-verifies that permission, and a `terminated` signal ends the subscription when access is lost. At action time, receiving an event grants no privilege: whatever the agent does in response, such as calling a tool, goes through normal MCP authorization.